**With the Claude Tag API, fields I omit stay untouched. So in Terraform I can list only the one setting I care about?**

That habit will erase data. A direct request to the Claude Tag API (beta, Claude Enterprise organizations only) does leave an omitted setting unchanged, but the Anthropic Terraform provider doesn't.

The channel and workspace resources require `settings`, and Terraform clears any of these five that you leave out: `enabled`, `instructions`, `model`, `environment_id`, and `guest_policy`. After that, the channel or workspace inherits the setting, and the value that was stored can't be recovered.

An empty value clears all five at once:

```hcl
settings = {}
```

Declare every one of the five whose stored value you want to keep.